The Ultipa plugin in the Claude marketplace, a Model Context Protocol (MCP) server for Ultipa Cloud and self-managed Ultipa GQLDB instances, has four tools for account and status information. These are `get_account`, `get_enterprise_status`, `get_trial_status` and `get_operations_lock`, covering the account, enterprise status, trial status and the operations lock.